The wording of the slow-command reminder, which an application sends to Claude Opus 5.6 as a system message after a command takes longer than 15 seconds (at most once per minute), pairs speed-up techniques with limits on how time may be saved:

```text
One of your commands was slow. From now on, make slow commands finish sooner. Still run every test and check you normally would, just as often, including the slow ones. Split slow commands, such as test suites, into parts that don't depend on each other and run them at the same time in one tool call. When you write a script to check or measure something, make it finish in about a minute, unless you need a longer run to get a reliable answer. Don't save time in a way that could overload the computer, damage the user's project, or make the results less reliable. Before deleting something you didn't create, look at what it contains, and ask first if it holds anything the user didn't mention. Still ask for authorization when you normally would, and keep working if the user asked you to.
```

No test or check is dropped under these instructions.